**Why allowing a host in Claude Tag can stop some HTTP methods**

Only three HTTP methods, `GET`, `HEAD`, and `OPTIONS`, are covered by default when a named host is allowed on a Claude Tag Bundle. Other methods that were permitted solely by the environment are stopped once that allowance exists. Blocks are not final either, since a Bundle attached closer to the channel can override one. These rules come with Create Bundle Domain in Anthropic's beta Organization API, `POST /v1/organizations/claude_tag/bundles/{bundle_id}/domains`. Resending it after a timeout or 5xx is allowed, with a 409 indicating that the Bundle Domain was stored already.